Reaching Claude Models on Google Cloud (Google managed) from application code starts with that platform's SDK client, and the name to type varies by language. A Ruby service uses `Anthropic::VertexClient`, a PHP app uses `Anthropic\Vertex\Client`, and Rust code uses `vertex::Client`. In C# the class is `AnthropicVertexClient`, in Java you use `VertexBackend`, and in Go you call `vertex.WithGoogleAuth()`. Outside those six languages, the client is created with `AnthropicVertex`.